**Backend's in C#, data scripts in Python, web layer in TypeScript. Official Claude client for all three, with reference docs?**

Yes on all counts. Python, TypeScript and C# each have a Claude Platform client SDK, meaning a library from Anthropic for calling the Claude API from that language. The Client SDKs reference documentation covers those three along with other client libraries.

The list runs longer if your stack grows. The Claude quickstart also walks through a first request in Java, PHP, Ruby and Rust. Installing the Rust SDK, for instance, looks like this:

```bash
cargo add anthropic
cargo add tokio --features macros,rt-multi-thread
```

Credentials come from the environment rather than your code: the SDK reads `ANTHROPIC_API_KEY` automatically, or uses your `ant auth login` sign-in when that variable isn't set.